**Managed settings for Claude Desktop sessions on third-party providers**

Claude Desktop sessions that use a third-party provider gained support for one more variable in managed settings in the Claude Code 2.1.323 release. According to the Claude Code changelog, the support "takes effect once Claude Desktop includes this version", so it depends on the Desktop app carrying that release. The variable in question is `CLAUDE_CODE_AUTO_MODE_MODEL`.